**Top-level fields of `BetaEnvironment` in the Archive Environment example (Claude API, beta)**

`BetaEnvironment`, the object returned by the Claude API's beta Archive Environment endpoint, shows ten top-level fields in Anthropic's example 200 response: `id`, `archived_at`, `config`, `created_at`, `description`, `metadata`, `name`, `type`, `updated_at` and `scope`. There, `type` is `"environment"` and `scope` is `"organization"`. The example is reproduced below with the `config` object omitted.

```json
{
  "id": "env_011CZkZ9X2dpNyB7HsEFoRfW",
  "archived_at": null,
  "created_at": "2026-03-15T10:00:00Z",
  "description": "Python environment with data-analysis packages.",
  "metadata": {},
  "name": "python-data-analysis",
  "type": "environment",
  "updated_at": "2026-03-15T10:00:00Z",
  "scope": "organization"
}
```